**Is there an official sample repo for Claude Managed Agents in Terraform?** *I learn faster from working code than from argument lists.*

Look in the GitHub repository of the Anthropic Terraform provider, `anthropics/terraform-provider-anthropic`, under `examples/managed-agents/quickstart`:

https://github.com/anthropics/terraform-provider-anthropic/tree/main/examples/managed-agents/quickstart

Anthropic's documented first configuration is based on that example and has three parts. It creates an environment, the cloud container where the agent's tools run, with limited networking. It defines an agent whose web search and web fetch tools are turned off. It also declares outputs for the IDs that a session needs, namely the agent ID and the environment ID.

The provider is in beta, so resource types and arguments can change, and these resources require an organization with access to Claude Managed Agents.